Administrators who set a provider list on developer machines and another in server-managed settings from claude.ai should not assume that Claude Code treats the two like other managed keys. A dedicated rule, which needs v2.1.285 or later, governs how the on-machine list and the server-managed list are combined. It is spelled out in the settings reference, in the Scope note for `allowedProviders`.